**Claude Science: asking how a result was made**

Claude Science, which adds scientific research tools to Claude, lets a user trace a result by asking about it. To see how a number or a figure in an analysis was made, the user asks Claude. Claude Science also lets the user see the code that produced a result, or download the analysis as a Jupyter notebook to explore in their own tools. Asking is one way to check the work, which matters because Claude can make mistakes.